A data analyst has seen a merchant agent's morning summary scroll past in a terminal and wants a copy she can load later, including the question that was asked and any structured pieces the agent produced.

The script `run_morning_digest.py` in Anthropic's commerce-agents repository prints two things on every run: the agent's reply and the `present_digest` payload, which is the structured digest. Adding the option `--out FILE` makes it also write the whole result as JSON. That file holds the prompt, the text, the digest and the other components.

```bash
python merchant-agent/managed-agents/scheduled-digest/run_morning_digest.py --out digest.json
```

With this command the analyst still gets the printed reply and payload, and she also has `digest.json` on disk. The saved file is the more complete record, since it contains the whole result.